The official plugin marketplace auto-install and gateway model discovery each have a separate control in Claude Code. Gateway model discovery is governed by an opt-in of its own, and the marketplace auto-install is stopped with `CLAUDE_CODE_DISABLE_OFFICIAL_MARKETPLACE_AUTOINSTALL` set to `1`. Neither is touched by the broad switch for nonessential network traffic, `CLAUDE_CODE_DISABLE_NONESSENTIAL_TRAFFIC`, so anyone using that switch who also wants no auto-install needs the extra variable:

```json
{
  "env": {
    "CLAUDE_CODE_DISABLE_NONESSENTIAL_TRAFFIC": "1",
    "CLAUDE_CODE_DISABLE_OFFICIAL_MARKETPLACE_AUTOINSTALL": "1"
  }
}
```